**Some cut-short input is omitted, not reported**

Unparseable input from Claude's fine-grained tool streaming normally earns a reply: a `tool_result` with `is_error` set to `true` and the raw text wrapped under `INVALID_JSON`. One kind of incomplete call is handled by omission. No error result is written for it, and when the application builds its next Claude API request, the call simply does not appear there. The call that gets this treatment is a strict tool call whose content block stays open in the stream.